# Claude Mythos 5.2 and the move from Claude Mythos 5.1

Claude Mythos 5.2, model ID `claude-mythos-5-2`, is the counterpart to Claude Fable 5.2 for organizations verified through Anthropic's verification programs. The Cyber Verification Program is one such program. An organization should confirm that it has access to Claude Mythos 5.2 before changing any model ID.

## Price

All three of these rates are lower than on Claude Mythos 5.1:

| Per million tokens | Claude Mythos 5.1 | Claude Mythos 5.2 |
|---|---|---|
| Input | $10 USD | $8 USD |
| Output | $50 USD | $40 USD |
| Prompt cache reads | $0.25 USD | $0.20 USD |

## Thinking blocks across versions

A thinking block holds reasoning from an earlier turn, and the client passes it back with the conversation. Compatibility between the two versions runs one way. Claude Mythos 5.2 reads blocks written by Claude Mythos 5.1, so a conversation begun on `claude-mythos-5-1` keeps its earlier reasoning on `claude-mythos-5-2`. Claude Mythos 5.1 can't read blocks from Claude Mythos 5.2. In that direction the API drops them, and the request still succeeds.

## The prefix check

The prefix check catches edits to `system`, `tools`, or earlier messages when thinking blocks are sent back afterward. Failing it on Claude Mythos 5.2 produces a 400 error. For applications on Amazon Bedrock, that error is a breaking change from Claude Mythos 5.1. Any code that alters those parts of a request between turns needs a test for prefix check failures, and the test should target `claude-mythos-5-2`.